To have your main Claude Code conversation run under a system prompt that you wrote, first define a custom agent in `.claude/agents`. Then make that agent the default for the conversation in one of two ways. The settings route is to add `"agent"` to `settings.json`. The command-line route is the `--agent` flag, typed as `claude --agent <name>` or `claude --agent=<name>`, where `<name>` is the agent you defined.